**Q: I'm writing help text for our users. What happens after they click "Link your Claude organization" in our app, and what if they have no Claude account yet?**

In the linked billing flow (beta), customers first sign in to Claude and pick an organization if their email belongs to several. Someone without a Claude account or Claude Console organization can create them there, add credits, and come back to finish linking.

Next they read how billing works and set a monthly spend limit for your app or continue without one. While your app is in testing, a limit of $50 or less is mandatory. An approval page then shows your app's name and what you're asking for, and says usage is billed under the organization's existing billing terms. An Admin or Billing user approves and returns to your app.